Six branches of an aquarium group each run a visitor Q&A kiosk in a separate workspace on the Claude API. The developer would like every branch's safety data to land in that branch's own storage and is about to script six Google Cloud Storage buckets.

Enterprise Frontier Safeguards (EFS), in beta, supports this layout on Claude Platform and on Claude Platform on AWS. Each workspace can use a different bucket, and the choice is made workspace by workspace in the Claude Console. The provider changes the first step, however. For Google Cloud Storage, Anthropic limits the number of buckets and workspaces, so the developer should talk to the Anthropic account team before running the script. Claude Platform also accepts Amazon S3 buckets, where each bucket in an AWS account needs its own CloudFormation stack or Terraform folder.